**Worked example: one newsletter through four skills of Email Marketing for GoHighLevel**

Suppose a shop owner wants to send a newsletter to customers through GoHighLevel, using MakeBox's Email Marketing for GoHighLevel plugin from the Claude marketplace. The plugin packages its tasks as named skills, and four of them fit this job in sequence.

1. **Drafting.** The owner asks for a newsletter. The `write-email-campaign` skill writes newsletters, announcements and offer emails, producing subject lines, preview text and the body. It displays the email as it looks in the inbox, and once the owner approves, it stores the email in GoHighLevel as a draft campaign.

2. **Tightening the subject.** The owner asks for a better subject line. That request belongs to `improve-email-subject`, which reworks subject lines and preview texts to be clear, honest and short, and to avoid being cut off on a phone.

3. **Scheduling.** The owner says "schedule the newsletter." Before `schedule-email-campaign` schedules or sends the campaign in GoHighLevel, it shows the exact subject, the sender, the audience with its size, and the date with the time zone.

4. **Reading the outcome.** Later the owner asks how the newsletter did. The `check-email-results` skill explains the campaign's results in plain words, covering opens, clicks, unsubscribes, spam reports and bounces, and says what to do next.